While reading through a 3D-printing service's quoting helper, a teammate circles two things: a multiplier of `1.37` with no explanation, and a pointer to `materials\resin.md`. The author replies that both work on his computer.

Both fail the code-and-scripts checks for an Agent Skill, the package of instructions and scripts that Claude uses here. The multiplier is a "voodoo constant", a value with no justification, and every value in a Skill's scripts should be justified. A Python comment stating where the number comes from fixes it; if nobody can supply a reason, the value needs rethinking.

The pointer is a Windows-style path. Claude navigates the Skill directory like a filesystem, and all paths should use forward slashes:

```markdown
See materials/resin.md for resin pricing.
```

He searches the other scripts and `SKILL.md` for stray backslashes and unexplained numbers before sharing.